"Finished thousands of years from now" is what Oluwaseun's build monitor printed, because he had multiplied a task's finish time by 1000 on the assumption that it was in seconds.

In the TypeScript Agent SDK, that value is `end_time` in the `patch` object of a `task_updated` message (`SDKTaskUpdatedMessage`), which reports a background task's state change. `end_time` is a Unix epoch timestamp already in milliseconds, so it compares directly with `Date.now()`.

The patch can also hold `status`, `description`, `total_paused_ms`, `error` and `is_backgrounded`. The `status` values are `"pending"`, `"running"`, `"completed"`, `"failed"` and `"killed"`. All six fields are optional, so Oluwaseun checks for each one before he uses it:

```typescript
if (message.type === "system" && message.subtype === "task_updated") {
  const { status, end_time, error } = message.patch;
  if (end_time !== undefined) {
    console.log(`ended ${Date.now() - end_time} ms ago`);
  }
  if (status === "failed") console.log(error);
}
```